Mei designs the interface for a recipe-planning app built on Claude. In user tests, people tap the button, see a blank panel for several seconds, assume the app froze, and tap again.

Her problem is perceived wait time, and the Claude Cookbook notebook "Latency Optimization on the Claude API" treats user experience design as a latency lever for exactly this. It recommends two techniques: stream outputs, and show loading states while the model is working. With streaming, Mei's users start reading as the response is generated and don't stare at an empty panel until the end. A loading state covers the stretch before any text appears, which the notebook measures as time to first token (TTFT). Both techniques are aimed at how long the wait feels to the person using the app.